**Code Review, PR Steward, and Claude Approvals by plan**

Code Review, PR Steward, and Claude Approvals are Claude Code features available only on the Team and Enterprise plans. None of the three is available on Pro, Max, or Ultra. The plan in question is that of the claude.ai account used to sign in. In an Enterprise organization with the HIPAA configuration applied, some plan features are turned off.